A media connection to Zoom can be re-established without authenticating again, a benefit called fault isolation. Three other benefits come from the same choice: control logic stays out of the way of media streaming, signaling and media servers can scale differently, and every media type can be given a connection of its own (split mode). The Zoom plugin for Claude in anthropics/knowledge-work-plugins cites these four as the case for the two-connection design of Zoom RTMS, with one WebSocket for signaling and another for media.